A database administrator is asked to let an AI assistant look at live data. He fears a change that it should never have made, and he also fears one heavy query that drags everything down. Capitec, the South African bank in Anthropic's customer case study, handles the two risks with two controls. At the time of the case study, no model could reach a system that writes data. Claude queries read replicas instead, which are copies of the data used for reading. Every query also passes through a proxy that Capitec built and open-sourced. The proxy estimates the query's cost and rejects anything too expensive. Capitec's engineers built this on a split that the bank's AWS rebuild had already made between systems that write data and systems that read it.